`anthropic.BadRequestError` is the Python SDK exception to catch around code that answers custom tool calls in Claude Managed Agents (beta), since a late result can be refused. A client handling one call at a time makes other calls wait while someone approves one. If the call closes in that time, such as after an interrupt or when the server archives its thread, the client still runs the tool. `call_tool` is your own function.

```python
try:
    result = call_tool(event.name, event.input)
    client.beta.sessions.events.send(session_id, events=[{
        "type": "user.custom_tool_result",
        "custom_tool_use_id": event.id,
        "content": [{"type": "text", "text": result}],
    }])
except anthropic.BadRequestError as error:
    print(f"Answer to {event.name} refused: {error.message}")
```